**The placeholder for a vaulted secret**

The placeholder is the value that sandbox code sees in place of the secret of a vault environment variable credential in Claude Managed Agents (beta). Managed Agents replaces it with the real secret only in outgoing HTTPS requests, and only when the destination is a host that the credential allows. The model therefore has no direct reach to the secret. The exception is a service that sends the secret back, for example an endpoint that echoes request headers. Environment variable credentials are not available with self-hosted sandboxes.